# How to Mount a GitHub Repository and a File in a Managed Agents Deployment

A deployment in the Claude API's beta Managed Agents feature is an agent configured to run autonomously. To give each of its sessions code and data, add a `resources` array to the body of `POST /v1/deployments`. The array takes up to 500 entries of three types: `github_repository`, `file` and `memory_store`. These steps use the first two.

1. Add a `github_repository` entry with the repository's GitHub `url`.
2. Supply `authorization_token` if the repository is private. The token is used to clone the repository, and a public repository doesn't need one.
3. Choose what to check out. Use `{"type": "branch", "name": ...}` for a branch, or `{"type": "commit", "sha": ...}` with a full hexadecimal commit SHA of 7 to 64 characters. Leaving `checkout` out gives you the repository's default branch.
4. Add a `file` entry whose `file_id` identifies a file that you have already uploaded via the Files API.
5. Set `mount_path` on either entry only when the default location doesn't suit you.

```json
{
  "name": "Storefront review",
  "agent": "AGENT_ID",
  "environment_id": "ENVIRONMENT_ID",
  "initial_events": [
    {
      "type": "user.message",
      "content": [{"type": "text", "text": "Review the code against the style guide."}]
    }
  ],
  "resources": [
    {
      "type": "github_repository",
      "url": "https://github.com/example-org/storefront",
      "authorization_token": "GITHUB_TOKEN",
      "checkout": {"type": "branch", "name": "develop"}
    },
    {"type": "file", "file_id": "FILE_ID"}
  ]
}
```

Neither entry sets `mount_path`, so the defaults apply. A repository is mounted at `/workspace/<repo-name>`, which here is `/workspace/storefront`, on the `develop` branch. An uploaded file is mounted at `/mnt/session/uploads/<file_id>`.